A Claude model that is newer than your self-hosted Claude Managed Agents server's release can still be used by its agents on Amazon Bedrock. With the `bedrock` provider, the server by default reads Bedrock's lists of Claude models, and those lists make the later model usable. The behavior is switched by `inference.list_models`, which is `true` unless you change it. Its environment variable is `CMA_INFERENCE__LIST_MODELS`, and no other provider uses the setting.